Each credential type in the Claude Tag API (beta, Claude Enterprise organizations only) matches one kind of secret that a Claude Tag Bundle stores so Claude can call an outside service. `basic` is for a username and password. `gcp_service_account_key` is for the key file of a Google Cloud service account. `oauth2_jwt_bearer` is for a private key used in the OAuth 2.0 JSON Web Token (JWT) bearer flow. `bearer` is for an API key or token that travels in an HTTP header. Choose among them by looking at the secret that you already have.